The basic React pattern in the Component View skill of the partner-built Zoom plugin (anthropics/knowledge-work-plugins) imports `ZoomMtgEmbedded` from '@zoom/meetingsdk/embedded' and types the client as `ReturnType<typeof ZoomMtgEmbedded.createClient>`. It keeps the client in a `useRef` and creates it only once, inside a `useEffect` with an empty dependency array. A second ref points to the container div, which the example sizes at width 100% and height 500px.

```tsx
import ZoomMtgEmbedded from '@zoom/meetingsdk/embedded';

type ZoomClient = ReturnType<typeof ZoomMtgEmbedded.createClient>;

const clientRef = useRef<ZoomClient | null>(null);
const containerRef = useRef<HTMLDivElement>(null);

useEffect(() => {
  if (!clientRef.current) {
    clientRef.current = ZoomMtgEmbedded.createClient();
  }
}, []);
```